The majority-class baseline is the score earned by always predicting the most common label in a test set. Under the class balance check in Claude Platform's eval health checklist, anyone building or auditing a classification-style eval inspects the label distribution and reports this baseline alongside the model scores. With both figures visible, a reader can see how much of a model's result exceeds what the label skew alone would provide.